**Three kinds of work in the GoMarble plugin for Claude, compared**

The capabilities named in the Claude marketplace listing for GoMarble, a plugin for paid advertising, can be sorted into three groups: work that produces analysis or documents, work that alters campaigns or spending, and work that runs on a schedule.

| Kind of work | Tasks that the GoMarble listing names |
|---|---|
| Analysis and documents | Diagnose performance, analyze winning creative (ad content), research competitor ads, write creative briefs, build reports |
| Changes | Cut wasted spend, shift budget, launch and edit Meta and Google campaigns |
| Scheduled monitoring | Set up agents that watch the user's accounts on a schedule |

The first group yields something to read, such as a diagnosis, a competitor review, a brief for new ads or a report.

Tasks in the second group act on budgets and campaigns, and a rule governs them. The listing states that "Changes are proposed first and applied only after you approve them." A budget shift therefore begins as a proposal, and it takes effect once the user has agreed to it. For launching and editing campaigns, the platforms that the listing names are Meta and Google.

Timing sets the third group apart. A user of GoMarble sets up an agent, and that agent then watches the accounts on a schedule.